A product manager for a travel app hears that customers find the built-in assistant slow to reply. The app already uses Claude 3.5 Haiku, and she doesn't want quicker answers if they are worse answers. An option announced on December 3, 2024 addresses that trade-off: latency-optimized inference for Claude 3.5 Haiku in Amazon Bedrock, powered by the AWS Trainium2 chip.

Inference is the step in which the model produces its output. Anthropic said that with latency optimization enabled, Claude 3.5 Haiku can deliver up to 60% faster inference speed, and that the model becomes significantly faster without compromising accuracy. The 60% figure is Anthropic's upper bound, so her gain could be smaller. The feature launched in public preview, and Anthropic directed developers to the Amazon Bedrock console to get started.